**Eligibility list versions: three properties**

An eligibility list version in the Claude API covers the organizations that Anthropic has determined meet the definition in one of its policies. Every version has three properties: it is complete, it is one file, and it never changes. The beta Get Eligibility List endpoint, which only Anthropic-approved platforms can call, returns a version as a `BetaEligibilityList` object.